**Comparing past M&A deals side by side**

To see what acquirers have paid for similar companies, an analyst can list each deal with its date, target, acquirer, deal value, enterprise-value multiples (EV/Revenue and EV/EBITDA), the premium paid and the reason for the deal. A median line at the bottom then condenses the multiples and the premium into summary figures, such as the illustrative 3.8x, 13.0x and 31%. This eight-column layout is the precedent transactions table in `valuation-methodologies.md`, a reference file of the initiating-coverage skill in the equity-research plugin of Anthropic's anthropics/financial-services repository.